**Getting `The list of installed plugins (installed_plugins.json) could not be read` in Claude Code. Fix?**

Start in your shell:

```shell
claude plugin list
```

If the output reports a record that this version of Claude Code can't read, follow the fix for that specific error. Otherwise, make `~/.claude/plugins/installed_plugins.json` readable again, for example by correcting its JSON or restoring the file from your own backup.

Whichever fix applies, start a new interactive session afterward. The error appears when Claude Code needs to read that file before replacing your plugin marketplace with the one your organization declares in managed settings, and the new session lets it carry out that replacement.